# Named subagents and agent teams in Claude Code

Claude launches a subagent in Claude Code through a call to the Agent tool. With nothing configured, a subagent spawned from the main conversation starts in the background unless it is `web-fetch`. (Skills with `context: fork` follow their own rules for running in a subagent, regardless of fork mode.) Starting a session with the agent teams feature enabled adds another possibility.

## The `name` parameter

With agent teams enabled at session start, Claude can pass `name` on the Agent tool call. It may choose to do this unprompted and without checking with you. A named subagent is addressable, which means that Claude can send it a message or resume it by that name after it has finished.

## When a name produces a teammate

In an interactive session with agent teams enabled, a name can change what gets launched.

| Agent tool call from the main conversation | Launches as a teammate? |
| :- | :- |
| Passes `name`, is not a fork, has no `isolation` on the call | Yes |
| Passes `name` and is a fork | No |
| Passes `name` and passes `isolation` on the call itself | No |
| Passes `name`, with `isolation` set only in the subagent's frontmatter | Yes |

The last row deserves attention. Frontmatter is the block of fields in a subagent's definition, such as its `description` and `model`. An `isolation` value written there doesn't block the switch to a teammate, and that teammate works in the main session's working directory.